`phone:write:site_customized_number`, `phone:delete:site_customized_number` and `phone:read:list_site_customized_number` are the granular OAuth scopes for customized outbound caller ID phone numbers on a Zoom Phone site. The first is listed for adding numbers, the second for removing them and the third for listing them. In the Zoom plugin's `granular-scopes.md`, within Anthropic's knowledge-work-plugins repository, all three appear only with an `:admin` or `:master` suffix, such as `phone:delete:site_customized_number:master`.